About $0.12 USD extra with Claude Fable 5.1, or about $0.03 USD extra with Claude Opus 5 and Claude Opus 5.5, is what a single Chartography chart cost when it ran by itself in Anthropic's measurements. Routine use avoids that extra amount because the agent's system prompt and tools are shared across its sessions. On Claude Managed Agents, the first request of a session gets them as a cache read whenever a session of the same agent ran in the 5 minutes before.